A platform engineer is writing a wrapper that appends options to `mcpdo` commands, and she needs to know which positions are legal.

`mcpdo`, the experimental MCP Inspector connection client, has these global flags: `--format`, `--plain`, `--connection` / `--conn`, `--catalog` / `--config`, and `--stored-auth-only`. Each can sit on either side of the subcommand, so both lines are valid:

```bash
mcpdo --conn my-server tools/list
mcpdo tools/list --conn my-server
```

There are two limits. Global flags have to appear ahead of any `--` on the command line. The `@name` shorthand for choosing a connection is stricter and must precede the subcommand, as in `mcpdo @my-server tools/list`. A wrapper that adds the connection at the end of the line should therefore use `--conn`.